**The transcript dims when a dialog opens**

In fullscreen, opening a Claude Code dialog such as `/model` began to dim the transcript behind it as of version 2.1.353, released on December 18, 2026. Third-party providers were left out of the change. Users who prefer the transcript undimmed while a dialog is open can disable the effect by setting `CLAUDE_CODE_DIM_BEHIND_DIALOGS=0`.